**MCP connectivity in Claude Managed Agents**

MCP connectivity is how an agent in Claude Managed Agents, Anthropic's hosted agent harness, reaches MCP (Model Context Protocol) servers. Remote servers are connected over HTTP using the streamable HTTP transport. A server that only speaks the deprecated SSE transport is still usable, because the connection falls back to SSE automatically. Private servers take a separate route called MCP tunnels, which is a limited research preview and must be requested before use.